**Q: Large chats are painful to send from Claude Code on my slow connection. Has Claude for Government done anything about that?**

It has, with conditions. Claude for Government release 2026.12.16.1 improved sending large chats on slow connections with Claude Code 2.1.340 or later. Start by checking that your Claude Code version is at least 2.1.340. Then check how it connects, because the improvement came with an exception: it didn't apply where Claude Code is set up to use a web proxy or custom certificates. With either of those in your setup, don't expect this improvement even on a qualifying version.